# Reference data in the fraud-detection skill

The healthcare plugin in Anthropic's GitHub repository anthropics/healthcare includes a fraud-detection skill whose detectors work by joining claims against outside data. That data has two parts: about 32 public reference tables held in a database file named `reference.duckdb`, and prose policy documents kept in `policy/`. One command retrieves both:

```
node scripts/fetch-reference.js <quarter>
```

None of this material is committed to the repository. It is populated at runtime under `~/.claude/data/healthcare/fraud-detection/`, and the parent directory can be changed by setting `$CLAUDE_HEALTHCARE_DATA`. The tables land in `data-cache/reference/<quarter>/reference.duckdb`, which holds roughly 37M rows and takes about 2GB. The policy text is stored as `policy/*.txt`, and `data-cache/corpus.duckdb` is populated by way of `LOAD-CLAIMS.md`. The plugin's install path must never be written to, because it is a versioned cache that an upgrade wipes.

Three files document the pipeline. `REFERENCE-DATA.md` is the map to consult when the fetch script fails, when a dataset moves, or when a needed table has not been wired in yet. The complete ingest spec for each dataset is the `SOURCES` definition inside `scripts/fetch-reference.js`. Dataset-specific CSV quirks are recorded in `scripts/CLAUDE.md`.

Some of the fetched data has a licensing condition. CPT codes and descriptions are copyright of the American Medical Association (AMA), and CPT is its registered trademark. Using CPT in the tool requires a valid AMA CPT license, which payers that process claims typically hold. The NCCI edits, the Physician Fee Schedule (PFS) data and the Medicare Coverage Database (MCD) data all carry the AMA's standard license notice. The skill does not redistribute CPT content; it reads the files that the user fetches under the user's own license.